# Reference card: what blocks connector submission in the Claude Console

**Feature:** sign-up from your connector, which offers **Continue with Claude** in a dialog box to people who add your connector in Claude. It belongs to signing in with Claude, a Beta Service, so behavior can change during the beta.

**Terms:** A *connector review request* asks Anthropic to review a connector. The *app* is the OAuth app that your live server uses. The *Console organization* is your organization in the Claude Console.

## Where an obstacle comes from

Two cases stop or cancel a connector review request, and they start in different places. The first starts in the app: a change that began a review of the app cancels an open request. The second starts in the Console organization: a data setting prevents connectors from being submitted in the Console. The table covers the second case.

| Data setting on the Console organization | Submit connectors in the Console? | Next step |
|---|---|---|
| Zero data retention | No | Contact Anthropic support |
| HIPAA readiness | No | Contact Anthropic support |
| Customer-managed encryption key | No | Contact Anthropic support |

## Reading the table

Each row applies independently. An organization with zero data retention alone goes to support, and so does one whose only such setting is HIPAA readiness or a customer-managed encryption key.

The rows are examples, so the table isn't a complete inventory of blocking settings.

Other conditions produce different symptoms. A connector that is missing from the Console or has no test button points to causes such as a missing role, or a listing that isn't published or isn't **Verified**.